**Q: I script a lot of `claude -p` calls and used to notice an extra Haiku request on each run. Does Claude Code still send that?**

Not for runs launched outside an SDK or IDE. That was the background Haiku auto-title request, and Claude Code 2.1.277 (September 18, 2026) removed it from `claude -p` runs started that way. The removal was limited to those runs and did not name ones launched from an SDK or IDE.

The same release improved session start-up for SDK and headless (`-p`) use. The first turn no longer waits on the per-directory CLAUDE.md lookup.